Runtime exceptions are the risk when a client library maps API values onto closed Java `enum` types and the server later begins returning a new value. The Claude API can be updated in exactly that way. To stay forward compatible, the Anthropic Java SDK defines its enum-like types, for instance `Model` and `AnthropicBeta`, as open classes that can also be constructed from any string through `of(String)`.